**Scheduling a Zoom meeting from a Team Chat bot**

When the sample Team Chat bot in the Zoom plugin (Anthropic's knowledge-work-plugins repository) has to schedule a meeting, it takes three values from the parsed LLM intent and adds the meeting type `2`, meaning scheduled:

```javascript
const { topic, start_time, duration } = intent.details;

body: JSON.stringify({
  topic,
  type: 2, // Scheduled meeting
  start_time,
  duration
})
```

Authentication uses a user access token, sent as ``'Authorization': `Bearer ${userAccessToken}` ``. The function doing this is `handleCreateMeeting`, and the POST request goes to `https://api.zoom.us/v2/users/me/meetings`.